**Worked example: two Anthropic organizations, one Google Cloud project**

Ostrava Freight has two Anthropic organizations. Organization A is applying for a program. Organization B creates the company's user profiles. The two are linked to each other in Anthropic's Verification Portal. Imani, an Admin in the Claude Console for organization A only, is asked to link a Google Cloud project for both purposes.

**Which organization?** Taken alone, the program purpose points to A, the organization that is applying. Sending user profile IDs points to B, the one that creates the profiles. With both purposes split across two organizations, Imani does not choose. She asks the Anthropic account team which to use. A guess would be costly, because she could neither unlink the project herself nor move it to the other organization herself.

**Is her role enough?** Not yet. The roles that can link are Admin in the Claude Console, and Owner or Primary Owner on a Claude Team or Claude Enterprise plan. Since B is linked to A in the portal, she needs a qualifying role in B as well.

**Does another organization use the project?** Imani learns that the project is used by the organization behind Claude Models on Google Cloud (Anthropic managed). That is a reason to contact the account team before linking, so she adds it to the same message. The organization behind Claude Platform on AWS would raise the same flag for an AWS account.

**What follows?** With answers in hand, the link has three parts: Imani identifies the project in the portal, a project owner runs the short setup that grants verification access, and Imani verifies.